The agent behind a bug-bounty triage dashboard lists GitHub's tool server in its definition, and the developer assumed that was the whole job. Reading the definition again, she sees that the agent's tools include nothing from that server.

Declaring a server and adding its tools are two steps in Claude Managed Agents (beta). With the Anthropic Java SDK, `addMcpServer` names an MCP server (an external provider of tools), and an MCP toolset gives the agent that server's tools. The toolset's `mcpServerName` must match the `name` used in the declaration.

```java
// On AgentCreateParams.builder()
.addMcpServer(BetaManagedAgentsUrlMcpServerParams.builder()
    .name("github")
    .url("https://api.githubcopilot.com/mcp/")
    .build())
.addTool(BetaManagedAgentsMcpToolsetParams.builder()
    .mcpServerName("github")
    .build())
```

`BetaManagedAgentsMcpToolsetParams` is in `com.anthropic.models.beta.agents`. Authentication for the server still comes from a vault attached to the session.